A lab-inventory assistant in Go reaches Claude Fable 5.2 through a client configured with a `bedrock.With...` option. The developer added code to pass declined requests to a backup model. Refusals still end the request, and no error appears anywhere.

The likely cause is where the Anthropic Go SDK's client-side refusal fallback middleware, from `lib/betafallback`, was registered. When a client uses a `bedrock.With...` or `vertex.With...` option, the middleware must be passed to `anthropic.NewClient` before that option. Placed after it, or attached to a single call, the middleware silently does nothing.

```go
client := anthropic.NewClient(
    fallbackOption, // first
    bedrockOption,  // second
)
```

In this sketch, `fallbackOption` holds the result of `option.WithMiddleware(betafallback.BetaRefusalFallbackMiddleware(...))` and `bedrockOption` holds the `bedrock.With...` option. A `vertex.With...` option takes the same second position.